**`"strict": true` in a tool definition**

`"strict": true` turns on strict tool use for a tool in the Claude API. With it, each completed call to that tool matches the tool's `input_schema`, the JSON Schema object that defines the expected parameters. This makes it a remedy for invalid tool calls, such as calls that omit a required parameter. The setting goes in the tool definition itself, which also holds `name`, `description` and `input_schema`.

```json
{ "strict": true }
```